**Q: I'm printing everything attached to a Managed Agents session in Ruby, and I assumed every entry has an ID. Is a plain loop over `entry.id` safe?**

Not quite, because one kind of entry lacks that field. `client.beta.sessions.resources.list(session.id)` returns the session's resources (its attachments, such as files) in `.data`, and an entry for a memory store has no `id`. Skip those entries before you read the ID:

```ruby
listed = client.beta.sessions.resources.list(session.id)
listed.data.each do |entry|
  puts "#{entry.id} #{entry.type}" unless entry.type == :memory_store
end
```

The guard compares `entry.type` with the Symbol `:memory_store`. With it in place, the same loop can run on sessions that include a memory store as well as sessions that hold only files.